`decided_by` identifies who answered a tool permission request in a remote session. It is set on Control blocks with `subtype` `permission_response` returned by Anthropic's Compliance API in remote session messages. `user` means the answer came from the session owner's signed-in Claude app, though this does not show that a person was present. `service` means Anthropic decided, and `none` means nobody answered. The field is null when the answerer is not known, and further values may be added.